Every Friday, an account lead at a travel agency sends her client a summary of ad results. The numbers she reports shift from week to week, Facebook and Instagram get lumped together, and the client keeps asking how current the figures are.

The Meta Ads Skills - Automations.app plugin for Claude, made by Automations.app, includes a skill aimed at this report: `meta-ads-cross-platform-reporting`. It builds a Meta performance scorecard for Facebook and Instagram with three features: stable metrics, breakouts, and freshness. Each one maps to a complaint she hears. Stable metrics keep the measures consistent between reports, breakouts divide the results into parts, and freshness speaks to how recent the data is. The skill is one of twelve in the plugin, which is listed in the Claude marketplace.